**What counts toward an agent session's spend cap**

An hour of running time adds $0.08 USD to a Claude Managed Agents (beta) session's total, and 1,000 web searches add $10 USD. Tokens count too, at the list price of whichever model served them. All three draw down the same spend cap, so tokens are only part of what moves a session toward its budget. The sum of these items is named the session's list cost, and it is the figure checked against the budget.